**Design Note: Sentence-Based Chunking for a Collection of Plain Prose**

**Context.** A team is building Retrieval Augmented Generation (RAG) in Python with the Claude API over plain-text articles, and must decide how to cut them into chunks for retrieval into prompts. No chunking strategy is best everywhere. The decision rests on these documents, this use case, and the balance the team accepts between implementation complexity and chunk quality.

**Simplest option considered.** Size-based chunking divides text into equal-length strings, so 325 characters could become three pieces of about 108. It is easy to build and takes any kind of document, but it pays no attention to where sentences end.

**Most sophisticated option considered.** Semantic-based chunking splits text into sentences, uses natural language processing to measure how related each sentence is to the next, and assembles chunks from related groups. It gives the most relevant chunks. The team set it aside because of its computational expense and its greater implementation complexity.

**Decision.** Sentence-based chunking is the practical middle ground. A regular expression separates the sentences, which are then grouped with optional overlap:

```python
import re

def chunk_by_sentence(text, max_sentences_per_chunk=5, overlap_sentences=1):
    sentences = re.split(r"(?<=[.!?])\s+", text)
    chunks = []
    start_idx = 0
    while start_idx < len(sentences):
        end_idx = min(start_idx + max_sentences_per_chunk, len(sentences))
        current_chunk = sentences[start_idx:end_idx]
        chunks.append(" ".join(current_chunk))
        start_idx += max_sentences_per_chunk - overlap_sentences
        if start_idx < 0:
            start_idx = 0
    return chunks
```

**Expected behavior.** With the defaults of five sentences per chunk and one overlapping sentence, a 12-sentence article produces three chunks: sentences 1 to 5, 5 to 9, and 9 to 12.